A sticky note on a robotics startup's monitor says, "New Claude workspace? Ask an admin to fix the review setting." Prototype teams spin up workspaces often, and the note gets missed.

Claude Platform can replace the reminder with a workspace policy. The setting in question is Anthropic Human Review, which lets a small, specialized team at Anthropic review the findings of automated safety monitoring. New workspaces on Anthropic-managed storage have it on by default.

To enforce its chosen Anthropic Human Review settings across new workspaces, the startup sets a workspace policy on its organization's Data retention page (platform.claude.com/data-controls/retention). The policy is the tool for new workspaces; the same page is where an Organization Admin configures an individual one. Turning review off on Anthropic-managed storage is part of Enterprise Data Controls, a beta on Claude Platform.